**Q: Can't I just chain coordinators in Terraform, so a Managed Agents coordinator spawns another coordinator that has its own team?**

That chain isn't allowed. For the `anthropic_beta_agent` resource of the Anthropic Terraform provider, `multiagent.coordinator.agents` lists the agents that a coordinator may spawn as session threads, and each agent referenced there has to meet three conditions. It must exist, it must not be archived, and it must not have `multiagent` set itself. The third condition produces a depth limit of 1, so a second coordinator, which would need its own `multiagent` configuration, cannot be referenced from the first one's list. The archive condition is worth remembering too, since destroying or replacing an agent through Terraform archives it.